# The `context_window` object in a Claude Code status line

The Claude Code status line is a bar at the bottom of the interface that runs a shell script you configure. Claude Code passes the script JSON session data on stdin and displays whatever the script prints. One object in that JSON, `context_window`, describes the live context window as of the most recent API response.

Token counts come in two forms. The combined totals are `total_input_tokens` and `total_output_tokens`, which report the tokens currently in the context window. The per-component form is `current_usage`, which splits the same counts into four categories:

* `input_tokens`: input tokens in the current context
* `output_tokens`: output tokens generated
* `cache_creation_input_tokens`: tokens written to the cache
* `cache_read_input_tokens`: tokens read from the cache

The two forms are related by addition. Consider this payload fragment:

```json
"context_window": {
  "total_input_tokens": 15500,
  "total_output_tokens": 1200,
  "current_usage": {
    "input_tokens": 8500,
    "output_tokens": 1200,
    "cache_creation_input_tokens": 5000,
    "cache_read_input_tokens": 2000
  }
}
```

Adding 8,500, 5,000 and 2,000 gives 15,500, because `total_input_tokens` is the sum of the three input categories. The value of `total_output_tokens` is the output of the most recent response. A script that must show cache hits separately from fresh input needs `current_usage`, since the combined total merges them.

The two forms also represent an empty state differently. Before the first API response, both combined totals are `0`, while `current_usage` is `null`. After `/compact`, `current_usage` is either `null` or all zeros until the next API call. A status line script should treat the `null` case and the all-zero case alike, as empty.